**Q: New to using a model as a grader. For my Claude API eval, my judge prompt is basically "which is better?" plus the two answers, and I parse whatever it writes back. How should I improve it?**

Make three changes.

First, replace "which is better?" with a concrete rubric, a list of specific properties the judge can check.

Second, have the judge treat the candidate text, meaning the answers being graded, as untrusted data. If an answer contains something that reads like an instruction, the judge should evaluate it as content and should not follow it.

Third, use structured output for the verdict. Your code then parses a fixed shape deterministically and no longer has to interpret free-form prose.